**What do I actually need to spell out when I set up an AI workflow for my business?**

Three things, according to the 4D Framework in Claude Academy's AI Fluency for Small Businesses course. The course calls this dimension Description, and an AI-powered workflow is guided by Product, Process and Performance Descriptions. A rich Description defines:

- what the system produces
- the step-by-step logic it follows
- its tone, its boundaries and its behavior rules

Take an automation that answers customer FAQs. You would state what a finished reply looks like, lay out the steps from incoming question to answer, and set how the replies should sound and which requests the system shouldn't handle.